The open questions bullet in the Corporate Development (Corp Dev) template of the S&P Global tear-sheet skill lists what a corp dev team would need to diligence before making a bid for a target. The template asks for concrete, actionable diligence items. Its good examples are regulatory approval timeline and jurisdictions, change-of-control provisions in key contracts, key-person retention risk (especially founders/CTOs), customer contract transferability, intellectual property (IP) ownership structure and outstanding litigation. The bullet belongs to the Integration Considerations part of the tear sheet.